**Telling apart the two mail certificate messages in self-hosted Managed Agents**

Two messages in the log of a self-hosted Claude Managed Agents server concern the mail certificate:

- `the certificate is not valid for the configured host`: change `mail.host` to one of the names on the certificate.
- `the certificate is signed by an authority this host does not trust`: use a certificate from an authority that your server trusts, or set up your server to trust your own certificate authority.

The first is about the name, the second about the signer. The `check-mail` command displays both, and each fix needs a server restart.